The new Claude experience, which combines chat and Claude Cowork, lets you create a scheduled task from any conversation. You have this experience if your message box doesn't show "Chat" and "Cowork" options. First, describe the task and how often it should run, for example, "Every Monday at 9 AM, summarize last week's messages in my team's Slack channels." Next, answer any questions Claude asks about the schedule or the task. Finally, review the task name, schedule, and instructions Claude proposes, and click "Schedule."